**Why a Claude Tag list shows only 20 channels**

If a Slack workspace has more channels set up for Claude than a single response shows, the list has been paginated. By default, list requests in the Claude Tag API (beta, available on a Claude Enterprise plan) return 20 items. To collect the rest, loop: read a value from the response, pass it on the next request, and stop when that value is `null`. The response field to read is `next_page`, and the request parameter that receives it is `page`.